**Q: How does a Claude Code Action workflow give Claude the tools to read a PR and comment on it?**

The automatic pull request review examples in the Claude Code Action solutions guide do it through the `claude_args` input, with an `--allowedTools` list. The version with progress tracking and the version without it use the same line:

```yaml
claude_args: |
  --allowedTools "mcp__github_inline_comment__create_inline_comment,Bash(gh pr comment:*),Bash(gh pr diff:*),Bash(gh pr view:*)"
```

That list has four entries. `mcp__github_inline_comment__create_inline_comment` is the tool for inline comments on specific code, and the three `Bash` entries allow the commands `gh pr comment`, `gh pr diff` and `gh pr view`. The guide counts specifying tools for commenting and reviewing among the key configuration points of the basic example.